**I'm writing the client-side handler. What comes back from the Claude API at the moment Claude's script invokes one of my tools?**

With programmatic tool calling, where Claude's code calls your tools from a code execution container, the response stops early and carries three things:

- `stop_reason: "tool_use"`
- a `container` ID
- a `tool_use` block for the tool that was called

Inside that block, the `caller` field identifies the code execution run that made the call. A traditional direct call is tagged `"caller": { "type": "direct" }` instead. Your handler then runs the tool and sends back the tool result. The script is paused in the meantime, and it can only complete once that result arrives.